For a GitLab comment containing `@claude` to launch a pipeline, something has to notice the comment and start the job. An event listener does this: a project webhook for "Comments (notes)" feeds it, and it calls the pipeline trigger API, passing variables such as `AI_FLOW_INPUT` and `AI_FLOW_CONTEXT`. This arrangement provides the mention-driven triggers of the beta integration Claude Code for GitLab CI/CD, and setting it up is optional.